**First week on Claude Platform here. Why would a feature need a special header at all, when I'm already calling the API?**

Because some capabilities aren't part of the standard API yet. A beta header lets you access experimental features and new model capabilities before they become part of it.

Async tools in Claude Managed Agents are a good example. By default, a managed agent can't answer you or do anything else until a tool call ends. Async tools let it keep working and respond to your messages in the meantime. The feature is in beta on select models, and its required beta header is `managed-agents-2026-04-01`. You send that header and also set `async_tools` to `{"type": "enabled"}` when you create the session.